A teammate pushes a brand-new skill folder to GitHub while your agent is still working on a task, and the agent never receives it. This is expected in the Claude Managed Agents beta: commits made mid-session don't change the set of repository skills, so only a fresh session will load the addition. The reason is the skill scan of the mounted repository's `.claude/skills` directory, which runs exactly once, when the session begins.